**Q: DevBench sounded useful when I read about Caylent, but it's strictly an internal tool that customers can't get, correct?**

That is mistaken. DevBench is Caylent's internal harness for large engineering backlogs, but Anthropic's case study on Caylent states that it is now available to customers of ACE, the Anthropic Consulting and Engineering practice that Caylent launched in April 2026. According to the case study, DevBench compresses hundreds of hours of effort into 10 to 20. As for the rest of the tooling, every stage of an ACE engagement runs on Claude Code, which is also the primary development environment for Caylent's own engineers.